Spend on Claude Tag, the Claude product in Slack, is sorted by how the work started. Direct messages are `dm`, a person addressing Claude in a channel or thread is `engaged`, an unprompted response is `proactive`, a scheduled routine is `scheduled`, and watching a channel on request is `monitoring`; more categories may appear later. In the legacy Claude Enterprise report `GET /v1/organizations/analytics/user_usage_report`, which needs a `read:analytics` key and covers only usage attributed to a user account, the label appears in `claude_tag_category`. It stays null for non-Claude Tag usage and whenever the request omits that grouping.

```bash
curl -G https://api.anthropic.com/v1/organizations/analytics/user_usage_report \
    -H "Authorization: Bearer $ANTHROPIC_API_KEY" \
    -d 'starting_at=2026-09-01T00:00:00Z' \
    -d 'group_by[]=claude_tag_category'
```